**I doubled-checked my token and body. Why does the error mention a sandbox?**

*Fresh token, identical request, yet Claude's fallback credit retry comes back as a 400 about network access.*

The cause is where the call originated, so editing the body won't help. When code in a sandbox with limited networking sends a retry that carries a fallback credit token, the API rejects it with this `invalid_request_error`:

```text
fallback_credit_token: cannot be redeemed from a sandbox with restricted network access; retry without it
```

Resend the request without the token. The token is the value that a refusal can include under the `fallback-credit-2026-07-01` beta so that a retry on another model isn't billed for caching the conversation again, so the resent request doesn't get that credit.